A Claude Managed Agents session can still have a memory store (public beta) attached and yet find its new memory writes rejected. Attaching that same store to a new session is refused too, as are edits to the store and attempts to create or update the text files, called memories, inside it. This is how an archived store behaves. The state is permanent, because the `archive` operation has no unarchive counterpart.